Claude Fable 5 works with two kinds of input and one kind of output. A request to it can contain text and images, and what it returns is text. The model is Anthropic's legacy Fable model, with the ID `claude-fable-5` on the Claude API. As an example, a developer could supply a photo of a whiteboard together with a typed instruction and receive the answer in written form.